The Plugins API is a part of the Claude API that is available to Claude Enterprise organizations only. This restriction covers its Get Plugin Version endpoint, `GET /v1/organizations/plugins/{plugin_id}/versions/{version}`, which retrieves one version of a Plugin. Two groups are excluded: Claude Platform (Claude Console) organizations, and organizations that have HIPAA readiness enabled.